Tomasz is the only IT administrator at a regional publisher, and he dreads being the sole person answering questions when editorial, sales and production all get a new AI tool at once. He wants colleagues inside each team whom others already trust.

A Claude Cowork rollout handles this with champions. Claude Cowork lets users on paid Claude plans delegate multi-step tasks and receive finished work, and champions are enthusiastic adopters who help drive peer adoption across their teams. The recommendation is to select 2–3 per department or team and include them in the pilot group, so that they can support colleagues from day one.

To find them, Tomasz should look for people who are already experimenting with AI tools or who volunteered for the pilot. The copy editor who keeps testing AI on style sheets is a natural pick for editorial.